**Q: Does the professor's review queue in the claude-for-legal clinic plugin leave any record of who signed off on student work, and why would that matter?**

Every action in the queue is logged. The supervisor-review-queue skill, part of Claude for Law School Clinics (`legal-clinic`), treats approval logs as clinic records. They document that a licensed attorney, solicitor, barrister or other authorised legal professional in the clinic's jurisdiction reviewed the student's work before it went to a client or a court.

The skill gives two reasons this record matters: the clinic's own compliance and student evaluation. The logged actions include approvals, edits followed by approval, and returns with a note. This queue and its log apply to clinics that selected the "formal review queue" supervision style.